A paralegal installed a PDF skill and tested it by typing "read this PDF." The agent read the file without loading the skill. She checked the skill's description, found that it matched her request word for word, and concluded that the skill was broken.

It may be working as expected. Agents typically turn to Agent Skills only when a task calls for knowledge or capabilities beyond what they can manage unaided. A simple one-step request can be handled with basic tools, so a PDF skill might stay unloaded even with a perfectly matching `description` in its `SKILL.md`. A well-written description can make the difference on tasks involving specialized knowledge: an unfamiliar API, a workflow particular to one domain, or an uncommon format. A more telling test for the paralegal is a request that depends on what the skill specifically teaches.